Should the rewritten prompt replace the old one? That is all the developer of a walking-tour audio guide needs to know. Claude writes a one-minute script for each landmark, and she has scripts from v1 and v2 for the same forty stops.

Her question is comparative, like a model migration, and pairwise blind comparison is the natural grader for it. A judge model reads the input and two candidate outputs, typically one from the current system and one from a baseline, and picks the better one. For each landmark, the judge gets the request plus the v1 and v2 scripts, presented only as A and B. A short rubric is optional; she can add one to steer the choice toward the qualities she cares about. Across the forty stops, the picks add up to a win rate for v2.